`permission_error`, sent with HTTP 403, is what a Messages request to the Claude API receives when the owner of the Developer API key has the Workspace User or Workspace Billing role in the workspace named by `anthropic-workspace-id`. Neither of those roles can send Messages requests. The error carries a message such as `The account linked to this API key does not have permission for this endpoint.`